Claude Models on Google Cloud comes in two forms, and the Anthropic TypeScript SDK assigns a separate client to each. The Google managed form is called with `AnthropicVertex`. The Anthropic managed form is called with `AnthropicGoogleCloud`, a beta client that receives its workspace through `workspaceId` in the constructor or through the `ANTHROPIC_GOOGLE_CLOUD_WORKSPACE_ID` environment variable.

```bash
# Google managed: AnthropicVertex
npm install @anthropic-ai/vertex-sdk

# Anthropic managed: AnthropicGoogleCloud (beta)
npm install @anthropic-ai/google-cloud-sdk
```